**Containing a slow system and skipping the permission question**

One slow or missing system should weaken only its own part of a brief, and a long wait should not look like a silent hang. To meet both aims, a skill in Anthropic's Claude for Financial Advisors plugin instructs Claude to announce what it will gather and why, then read every connected system in parallel once the household's identity is confirmed. Asking "should I start?" is ruled out, because approval is reserved for the Step 8 CRM writes and any final format conversion. These instructions belong to estate-and-tax-brief.